**Q: What does the first response look like once programmatic tool calling is on?**

In the Claude Cookbook's example of November 24, 2025, run on `claude-sonnet-4-6` through the Python SDK's beta Messages API (`advanced-tool-use-2025-11-20`), the first response had `stop_reason` `tool_use` and three content blocks. Programmatic tool calling (PTC) lets Claude write code that calls your tools from the code execution environment, and the blocks show both steps:

1. A text block said that Claude would start by getting the engineering team members and their expenses.
2. A server tool use block, with ID `srvtoolu_015mWPqaFni4B313UieCxbny` and caller `direct`, held the Python code that Claude wrote.
3. A `get_team_members` tool use block, with ID `toolu_016EtCE7G5rH645G3gvjzrP6` and input `{"department": "engineering"}`, had the code execution environment as its caller.

The client ran `get_team_members` in response to that third block.